When building a request that fetches an RBAC Group's Claude Code managed settings from the Claude API, one header may be skipped and another may not. The value `ce-claude-code-managed-settings-2026-10-06` has to be sent in `anthropic-beta`, or the call returns `404`. The version string is optional, so `anthropic-version` can be omitted. These rules apply to Get RBAC Group Claude Code Managed Settings, a beta endpoint that is limited to Claude Enterprise organizations.